**Observability that agents can use**

The first project in Michael Moore's December 2026 Anthropic article "Seven security projects for defenders to start now" is to make security data usable by AI agents. Anthropic had earlier advised defenders to collect logs centrally, keep them well beyond 90 days and give agents read-only access. The longer project makes that data complete and accessible. It begins with a benchmark: a team lists the 10 questions it would need answered in an incident's first hour and times each one.

Completeness comes first. Mandiant reports that attackers deliberately go after edge and core network devices such as VPNs and routers, which typically lack endpoint detection and response (EDR) telemetry. Moore advises feeding logs from those devices into the same pipeline as logs from hypervisors, SaaS applications, build systems and the organization's own AI agents.

Legibility comes next. Where possible, events should be normalized to a common schema such as OCSF, clocks synchronized, events recorded in UTC, and users, hosts and workloads given consistent identifiers. Every field's meaning should be documented, since an agent, like a new analyst, may draw the wrong conclusion from an undocumented field.

Context is the third layer. In Moore's words, "Logs say what happened, but not whether it matters." Agents therefore need read access to what analysts carry in their heads: source code, asset inventory, service ownership, network topology, change records and past incident reports. That combined access would be valuable to an attacker, so each agent gets its own identity, only the sources it needs, and treats log contents as untrusted input.

Moore reports that at Anthropic, human analysts can query all security-critical logs in natural language, and each investigation can be audited for exactly what Claude examined.